**`allowed-tools` with `AskUserQuestion`, `ToolSearch`, and one other tool, in a Markdown file that isn't a skill. Privileged?**

That depends on the third tool. The Claude Enterprise Plugins API looks at `allowed-tools` (tool pre-approval) in the frontmatter of every Markdown file in a plugin version, whether it is a skill, a command, or anything else, so the file type gives no exemption. The value is ignored in two cases: it is empty, or it lists one or more of `AskUserQuestion`, `TodoWrite`, and `ToolSearch` and nothing else. If your third tool is `TodoWrite`, this condition is not met. With any other tool, a version that is not `remote` gets `reach: privileged`.